A Windows developer who wants a Zoom Video SDK session to show custom video as a virtual camera has two related places to look. Zoom's official sample for the job is `VSDK_sendRawVideo`, kept in the GitHub repository `zoom/videosdk-windows-rawdata-sample`. A C++ implementation that links to that sample appears under `partner-built/zoom-plugin` in Anthropic's knowledge-work-plugins repository, as the Zoom plugin's example page titled "Send Raw Video".